A capacity plan can go wrong by counting an hour of creative work as equivalent to an hour of admin work, or by forgetting sick time, vacation and holidays. It can also overlook the cost of meetings and context switching, or book people to 100% with nothing spare for surprises. Anthropic's Operations plugin names these four mistakes as common pitfalls in its `/capacity-plan` skill.